**solstone connector for Claude: what do I need before adding it?**

Two things are required for the solstone connector, which lets Claude work from a solstone personal journal. The first is the solstone journal itself, on a Mac, Windows or Linux computer. The second is solstone.me, a paid service that gives your journal an address Claude can reach. If you reach your journal another way, go to the setup guide on support.solstone.app, which covers both approaches: using solstone.me and using your own route to the journal.